The discovery document for signing in with Claude (beta) describes the supported OAuth flow in five fields. `response_types_supported` holds `code`, and `response_modes_supported` holds `query`. `grant_types_supported` lists two grants, `authorization_code` and `refresh_token`. `code_challenge_methods_supported` contains the single method `S256`. The flag `authorization_response_iss_parameter_supported` is set to `true`.